**Q: claude-code-playground isn't quite what I need. Where does Anthropic keep starter apps, notebooks and plugins I can install?**

The README of anthropics/claude-code-playground sends readers to five other Anthropic repositories, depending on the need:

- For deployable starter apps to clone, go to anthropics/claude-quickstarts.
- API notebooks and tutorials are in anthropics/claude-cookbooks.
- Installable Claude Code plugins are in anthropics/claude-plugins-official.
- Agent Skills examples and the skills spec are in anthropics/skills.
- Claude Agent SDK demo apps are in anthropics/claude-agent-sdk-demos.

The playground itself is a collection of Claude Code setups, skills and demos from the Anthropic DevRel team, and its demos are described as stories of how a result was made rather than templates to fork.